"Build with Claude" was an activity at the Makers Station at Code w/ Claude 2026. Each participant worked with three things: an M5Stack Cardputer, a USB-C cable and Claude Code. The participant described to Claude what to build, and Claude then wrote the code and flashed it over to the Cardputer. Participants were invited to try it out and then come back to make something else.